The Pliant connector for Claude handles transactions and accounting data in Pliant, a corporate card and spend management platform. Its Transactions feature lets users comment on, categorize, assign and split transactions. Its Accounting feature lets them maintain four kinds of data: suppliers, projects, categories and VAT rates.